State and federal antitrust and trade regulation laws are not the only ones that matter to a Model Context Protocol contributor, since applicable antitrust or competition laws of other countries count too. The standard of effort expected from anyone who participates in or contributes to the project is "best reasonable efforts" to comply with all of them. That commitment comes from the MCP Antitrust Policy.